Years ago, a hosting administrator tightened per-user resource limits on the company's Linux and macOS machines. Now Lena, who inherited those machines, is getting them ready for developers who want Claude to work on them remotely, and the developers' desktop app has just been updated.

The feature in question is Claude Desktop's SSH remote sessions, where the Claude Code engine runs on the host under the SSH user's account. With Claude Desktop 18.57950.2 or later, Linux and macOS hosts need a stack limit of at least 540 KB. Lena should check the stack limit that applies to those users on each Linux and macOS host, and raise any that's below 540 KB before people connect.